**What URL do I call to look up a batch I already submitted to the Claude API?**

Send a GET request to `/v1/messages/batches/{message_batch_id}`. This is the Retrieve a Message Batch endpoint of the Claude API's Message Batches API. Replace `{message_batch_id}` with the ID of the batch you want to inspect, and a successful call returns a `MessageBatch` object describing that batch.

Against Anthropic's API host, a request for the batch `msgbatch_013Zva2CMHLNnXjNJJKqJ2EF` looks like this:

```
GET https://api.anthropic.com/v1/messages/batches/msgbatch_013Zva2CMHLNnXjNJJKqJ2EF
```

The method is GET, and the batch is identified in the path itself. The `MessageBatch` object that comes back includes fields such as `processing_status` and `results_url`.